# The Zoom plugin's REST API skill

The Zoom plugin is a partner-built Claude plugin in Anthropic's knowledge-work-plugins GitHub repository. It helps people plan, build and debug Zoom integrations. One of its skills, kept at `skills/rest-api/SKILL.md`, is named `build-zoom-rest-api-app` and is headed `/build-zoom-rest-api-app`. It is a reference skill for the Zoom REST API.

## When it applies

The skill assumes that an API-based workflow has already been chosen. From that point it serves five needs: selecting endpoints, applying resource-management patterns, meeting OAuth requirements, staying aware of rate limits, and debugging API errors. It describes itself as background reference for deterministic server-side Zoom automation and resource management, and it does not ask to be the first stop. Its instruction is to prefer `plan-zoom-product`, `plan-zoom-integration` or `debug-zoom`, and to route to it afterward for endpoint-level detail.

## The API it covers

According to the skill, the Zoom REST API provides 600+ endpoints. They allow a program to manage meetings, users, webinars, recordings, reports and all Zoom platform resources.

## Where endpoint information comes from

Zoom's official documentation is the API Hub at https://developers.zoom.us/api-hub/. The API Hub also has OpenAPI inventories, which are lists of endpoints organized by domain, at addresses of this form:

```
https://developers.zoom.us/api-hub/<domain>/methods/endpoints.json
```

The skill states that most of the domain files in its `references/` folder are aligned to these `endpoints.json` inventories. It tells the reader to treat those files as the "local source of truth" for discovering methods and paths. The alignment claim covers most of the domain files, not all of them.